# Ramp limits on the Claude API

A ramp limit is a cap on growth. On the Claude API, it restricts how fast an organization's token usage on a model can increase. Anthropic announced the mechanism in a changelog entry titled "Claude API adds ramp limits," which stated that the API now enforces these limits and described them as rolling out to Claude API organizations.

## A second kind of limit

Ramp limits are separate from an organization's rate limits. Staying under the rate limits is therefore not enough to rule out a rejected request. When traffic jumps sharply, a request can come back with a 429 `rate_limit_error` even though the organization has not reached its rate limits. The error type names rate limiting, but in this case the cause is the speed at which usage rose.

Consider an organization whose traffic to one model has been low and then climbs steeply. Its usage may remain under its rate limits the whole time, and some requests can still return a 429 because of the jump itself.

## What falls outside ramp limits

Anthropic names two exclusions:

- **Cache reads.** These don't count toward ramp limits.
- **The Message Batches API.** This API isn't subject to ramp limits.

The two exclusions differ in kind. The first removes one category of usage from what is counted, while the second places a whole API outside the mechanism.